Priya tracks her startup's Claude API bill and wants to know whether the checks behind Claude Code's auto mode add to it. Auto mode uses a classifier, and the place where that classifier runs determines whether its overhead is billed.

Claude Code 2.1.278, released September 19, 2026, made the server-side classifier the default for Claude API and Enterprise users, and also on Bedrock, Vertex, Foundry and gateways. That server-side classifier carries no charge for classifier overhead. The release also made Claude Code warn when it falls back to a billed classifier, so Priya should watch for that warning.

She can run `claude --version` to see which version her team has installed. The `Auto mode server` row in `/status`, added in the same release, shows whether a given session's classifier runs on the server.